# Checks that leave things as they are

Some `POST` endpoints in the Claude API's beta Organization reference are checks. They report what would happen, or what a remote system answers, without altering the object being checked.

Two of them concern plugin marketplaces, the places where Plugins live. Both ask whether a marketplace would synchronize into claude.ai, and neither connects or stores it. They differ in input: `POST /v1/organizations/plugin_marketplaces/validate_repository` examines a marketplace held in a public GitHub repository, while `POST /v1/organizations/plugin_marketplaces/validate_archive` examines a `.zip` of the marketplace directory that the caller uploads.

A third check concerns telemetry destinations, the OpenTelemetry destinations registered for an organization. `POST /v1/organizations/telemetry_destinations/{destination_id}/test` makes a single attempt, never retried, to deliver a span called `anthropic.test` using the headers registered for the destination. Configuration, `state` and `delivery_health` stay the same afterward, and being disabled does not exclude a destination from testing. The HTTP status does not carry the verdict, since it is 200 even when the destination gave no 2xx answer. A `result` of type `success` or `failure` does, and a failure's reason appears in `error`.

One marketplace `POST` contrasts with these. On the path `/v1/organizations/plugin_marketplaces/{marketplace_id}`, `GET` retrieves a marketplace by ID, but `POST` makes a change: it sets the default installation setting of one of the organization's own marketplaces. An installation setting says which members a Plugin is for. Each Plugin in the marketplace that lacks its own setting takes the default as its organization-wide setting, and so do Plugins added later.